Fatima, Primary Owner at a nonprofit, wants the fundraising director to run his own reports on how his staff use Claude. She types his name into the search box, but the entry is greyed out and she can't select it.

She is in **Manage access** for smart reports, the Claude Enterprise screen where non-admins get delegated access. A greyed-out name, labeled **Not on Custom roles**, means the person isn't on the **Custom roles** access level. Custom roles require that level, and the automatic **Smart Reports delegates** role that grants the reporting permission is a custom role.

Fatima changes the director's access level in **Organization settings > Members**. If the nonprofit's identity provider sets access levels, the change is made there instead. She then closes and reopens **Manage access**, adds him, and chooses the groups, departments, or cost centers he can report on.